Transcripts that remain in storage until the developer removes them follow from sessions being stateful resources. This is how Claude Managed Agents, the beta feature for running tasks with reusable agents, treats session data. Its zero data retention (ZDR) status is accordingly given as "Not eligible", with a single exception made for Managed Agents that are self-hosted and fall under Legacy ZDR.